An IT trainer plans to fetch a wiki page, fix a paragraph in code and save it back. She needs a form of the page's content that works in both directions.

Confluence Cloud offers a page body in several formats. A GET request picks one with `?body-format=X`, and a write names one in `body.representation`. The confluence-api skill's endpoint reference in Anthropic's claude-tag-plugins repository marks two formats as both readable and writable: `storage`, a string of XHTML with `<ac:...>` macros, and `atlas_doc_format`. A third writable format, `wiki`, is legacy wiki markup that is write-only and deprecated, so she can't read a page in it.

She chooses `storage` for both steps:

```
GET /api/v2/pages/12345?body-format=storage
```

```json
"body": {"representation": "storage", "value": "<p>Fixed paragraph</p>"}
```